Recording which batch or sample each cell belongs to, and marking which genes are highly variable, are recommended but optional parts of an AnnData object for scvi-tools. Anthropic's Bio-Research plugin, in its scvi-tools data preparation reference, stores the batch or sample identifiers in `adata.obs["batch"]` and the boolean mask of highly variable genes in `adata.var["highly_variable"]`. Both are put to use in code such as this:

```python
adata = adata[:, adata.var['highly_variable']].copy()
scvi.model.SCVI.setup_anndata(adata, layer="counts", batch_key="batch")
```